A tabletop-miniatures shop has a TypeScript helper that spreads its whole settings object into the Claude API client. It ran quietly on `@anthropic-ai/sdk` v0 and throws the moment it runs on v1 (API version `2026-10-21`).

The settings hold more than one way to log in. Version 1 throws a `TypeError` when two or more of `apiKey`, `authToken`, `credentials`, `config`, and `profile` reach `new Anthropic()` or one `withOptions()` call. Values that are `null` or `undefined` don't count, so unused fields can stay empty.

In this shop's case the pair was `apiKey` and `credentials`. Version 0 sent the key and ignored `credentials`, which the shop had meant to use all along:

```typescript
// Throws a TypeError in v1
const broken = new Anthropic({ apiKey, credentials });

// Authenticates with credentials
const client = new Anthropic({ credentials });
```